**Some of our Windows developers have two or three copies of git installed. I set the system config, but Claude Desktop seems to ignore it. Which git is it using?**

Claude Desktop on 3P runs whichever `git` comes first on the user's `PATH` when it clones a plugin marketplace. Every git installation has its own system-level configuration file, so you may have written your setting to a file that this first `git` never reads.

To check, run this in the user's terminal on the affected device:

```powershell
git config --system --show-origin --list
```

The output lists the system-level settings of that first `git`, and each one comes with the path of the file that holds it.